**How far "Allow access to the MCP connector" reaches**

**Allow access to the MCP connector** governs more than direct Messages API calls. Once an organization admin turns it off in the Claude Console, a message batch gives an `errored` result to each request that includes `mcp_servers`, the parameter naming remote Model Context Protocol (MCP) servers. Claude Managed Agents is affected too: its sessions can't use MCP servers. The setting, which controls the beta MCP connector, is offered only on the Claude API, Claude Platform on AWS, and Claude Models on Google Cloud (Anthropic managed), and a change may need up to an hour to apply.